**Q: How much time does the slow-command reminder really save on Claude Opus 5.6, and does placement matter?**

Placement matters. The reminder is Anthropic's text telling the model to make slow tests, builds and scripts finish sooner while still running every check. Delivered as a system message in the conversation, it lowered average time by roughly 15 percent in Anthropic's testing of Claude Opus 5.6. Quality stayed similar, and cost went up slightly. The same wording added to the system prompt gave a smaller gain of about 8 percent. To use the system message route, send it when a command exceeds 15 seconds, at most once per minute, and keep each one in the history.